A developer who wants an agent in the Claude Managed Agents beta to call tools on an MCP (Model Context Protocol) server chooses the connection according to the kind of server. A remote server qualifies if it exposes an HTTP endpoint. If the server is private, the connection goes through the feature called MCP tunnels.